**Worked example: sorting a list of tasks at an investment firm**

Suppose a manager at an investment firm has eight open items and wants to sort them using Anthropic's guide "The AI investment firm." The guide lists, for each seat (a function at the firm), what Claude takes on and what stays with the team.

1. Prepare the morning brief.
2. Decide whether to do a deal.
3. Write a breach note.
4. Decide whether to escalate a risk.
5. Run fee checks.
6. Make a valuation call.
7. Fill in an investor questionnaire.
8. Settle the messaging to investors.

Items 1 and 2 fall under portfolio management and deals, a front-office seat. Claude takes the morning brief, along with what-ifs and diligence checks. Item 2 goes to the team, which keeps judgment, market view and which deals to do.

Items 3 and 4 belong to risk management in the middle office. Breach notes are Claude's, as are daily commentary and scenarios. Escalation timing is a team decision, and so is which risks matter.

Items 5 and 6 come from fund finance and treasury in the back office. Fee checks sit with Claude beside close prep and shadow NAV (net asset value) tie-outs. The team retains valuation calls and the administrator.

Items 7 and 8 are investor relations work, also back office. Anthropic's guide gives Claude questionnaires, letters and meeting prep, while investor relationships and messaging stay with the team.

The result is that the odd-numbered items go to Claude and the even-numbered items stay with people.